An agent that Jonas set up for a publishing workflow runs commands with relative file names, and he can't tell which folder those names start from. His job list also has a name column that sometimes has nothing to show.

Two fields of the session object in Managed Agents on Amazon Bedrock (beta) explain this. `working_directory` is the absolute path in the sandbox where the session's built-in tools start. In the documented Create Session example, the request did not set it and the response held the default:

```json
"title": "Claim 2291",
"working_directory": "/mnt/workspace"
```

To start elsewhere, Jonas sends `working_directory` in the `POST /anthropic/v1/sessions` body: an absolute path of up to 1024 printable ASCII characters with no ".." segment. `title` is the human-readable session name and is null until set, so he either sends a `title` (up to 500 characters) or handles null in his list.